**Adding skill evals to Claude Code from the official marketplace**

Running automated skill evaluations inside Claude Code starts with a plugin from the official marketplace, and the installation route depends on where you work. Users of the desktop app or the VS Code extension install it from that marketplace. Terminal users first launch a session with `claude` and then type `/plugin install skill-creator@claude-plugins-official` at the prompt inside the session, not in the shell. The plugin that gets installed is skill-creator.